On some turns, a car dealership's chat agent is told which function to use, and on others Claude is left to decide. The developer flips this control from request to request on the Claude API, then notices that the long, cached dealership instructions are never being reused.

The control is `tool_choice`, and varying it between requests is a likely reason that every request becomes a prompt cache miss. There are two ways out. One is to keep `tool_choice` stable across the requests. The other, for an app that needs it to change, is to place the `cache_control` breakpoint before the variation point. The same symptom can also come from a changing thinking configuration or `output_config.effort`, and those two should stay constant for the life of a cached conversation.